A pharmacy chain's chatbot team reserved prompt space using figures from `tiktoken`, and the real prompts sent to Claude keep turning out larger than planned. The cause is the tokenizer, the component that splits text into the tokens a model reads. `tiktoken` belongs to OpenAI and does not split text the way Claude does. On typical text it reports about 15-20% too few Claude tokens, and on code or non-English input it falls short by much more, which hurts this team's Vietnamese-language store FAQs in particular.

The fix is to ask the Claude API itself through the `count_tokens` endpoint, naming the model ID that will answer the chats, since counts are model-specific. With the Anthropic Python SDK:

```python
from anthropic import Anthropic

client = Anthropic()
faq = "Cửa hàng mở cửa lúc mấy giờ?"
resp = client.messages.count_tokens(
    model="claude-opus-5-6",
    messages=[{"role": "user", "content": faq}],
)
print(resp.input_tokens)
```